**What the RAG guide's judge marked incorrect**

In the Claude Cookbook guide "Retrieval augmented generation" (July 2, 2024), the recorded end-to-end evaluation had Claude 3.5 Sonnet judge each generated answer against a reference answer. The judge returned `<is_correct>false</is_correct>` when key points of the reference were left out. Other implementation details, even ones the judge admitted might be useful, did not make up for the gap. A question about getting JSON output with tools showed this: the answer described tool usage in general but omitted the single tool, the `tool_choice` setting and the model's perspective, so it failed.